`auth` and `vault_id` are the two required arguments of the `anthropic_beta_vault_credential` resource in the Anthropic Terraform provider. `auth` holds the authentication configuration for the credential, and `vault_id` is a string identifying the vault to create the credential in. The vault identifier cannot be updated in place: changing `vault_id` replaces the resource, which means Terraform destroys it and creates it again.

```terraform
resource "anthropic_beta_vault_credential" "example_beta_vault_credential" {
  vault_id = anthropic_beta_vault.example_beta_vault.id
  auth = {
    static_bearer = {
      token_wo         = "bearer_exampletoken"
      token_wo_version = 1
      mcp_server_url   = "https://example-server.modelcontextprotocol.io/sse"
    }
  }
}
```